When an operator asks to "design an experiment", "start an experiment", "run the eval/ablation", "pre-register" or "seal the pre-reg", one component of a Claude marketplace plugin is meant to be invoked automatically. These phrases, among other requests, appear in that component's description as auto-invoke triggers. The component is "experiment", a hashed/sealed experiment workflow framework, and the plugin that includes it is MethodSeal.